A solo developer runs a knitting-pattern resizer in which Claude recalculates stitch counts with Python. The setup is old and limited to that one language, and the developer fears that newer setups favor shell commands so heavily that the whole flow would need rebuilding.

No rebuild is required. The resizer uses `code_execution_20250522`, the legacy version of the code execution tool. Under the current versions (`code_execution_20250825` or later), existing Python code execution works exactly as before, and Python-only workflows need no changes. The upgrade itself is a new `type` value in the request:

```json
{"type": "code_execution_20250825", "name": "code_execution"}
```

The exception is code that reads response blocks programmatically. If the resizer extracts numbers from `code_execution_result` blocks, that part needs attention, because the Claude API now sends `bash_code_execution_result` and `text_editor_code_execution_*_result` instead.